**Finance says a Managed Agents session that paused at its $10 budget was billed at less than $10. Did it stop early?**

Probably not, if your organization has negotiated discounts. A session budget in Claude Managed Agents (beta) is measured against list cost, which prices the session's consumption at public list rates. List cost is not your contracted price. The session reaches its budget when the list-price total hits the cap, whatever discount you hold, so your billed spend might come in lower than the cap. A budget of `"1000"` (the amount is in cents, so $10) therefore limits list-price consumption to about $10. Choose the amount in list-price terms rather than in terms of what you expect on the invoice.